Rate limits are one area where Claude Fable 5.2 and Claude Mythos 5.2 differ. Claude Fable 5.2 has a rate limit of its own, separate from the combined limit shared by Claude Fable 5.1 and Claude Fable 5. Claude Mythos 5.2 has no separate limit. It shares one combined limit with Claude Mythos 5.1 and Claude Mythos 5.